**Should I explain how dropouts are analyzed in the withdrawal section of the NIH/FDA protocol template?**

No. The template used by Anthropic's clinical-trial-protocol skill places the analytical handling of these participants in Section 9, on statistics, and says Section 7.2 should not discuss it. Section 7.2, Participant Discontinuation/Withdrawal from the Study, has two related jobs. It stresses capturing the reason for each withdrawal or discontinuation, because the reason may affect whether that participant's data are included in the analysis of results. It should also discuss replacing participants who withdraw or discontinue early, if the trial allows replacement.